**`order_by=time` on Get Token Usage By Dimension**

`order_by=time` sorts the rows of `GET /v1/organizations/analytics/usage`, a beta Claude API endpoint, by time bucket. The buckets follow the `order` direction, which puts the newest first by default. Inside a single bucket, rows are ranked by `total_tokens`, highest first. The setting works only together with `time_bucket_width`, the parameter that splits a report into time buckets. Without it, `time` gives the same order as `total_tokens`.

```
GET /v1/organizations/analytics/usage?starting_at=2026-03-01T00:00:00Z&ending_at=2026-03-08T00:00:00Z&time_bucket_width=1d&group_by[]=model&order_by=time
```